Looking for a record of Anthropic personnel accessing data that sits in your own bucket on Claude Platform (the Claude API, set up in the Claude Console)? No such record is produced for customer-owned storage, the kind of storage required by the beta Enterprise Frontier Safeguards (EFS). For the data that it does cover, Anthropic has a feature that logs access by its personnel, and that feature is named Access Transparency.